`role_ids`, the list of RBAC Role IDs attached to an RBAC (role-based access control) Group, can come back as `null` from the `anthropic_beta_rbac_group` data source in the Anthropic Terraform provider. A `null` value means that role data was temporarily unavailable. It is not the same result as an empty list, and the documented way to tell the two apart is to retry. The provider is public beta pre-release software.